**Q: I assumed skill-creator's Post-hoc Analyzer gives a pass/fail on instruction following, and only for the losing run. True?**

Both parts are mistaken. The Post-hoc Analyzer, which Anthropic's skill-creator plugin (`anthropics/claude-plugins-official`) runs after a blind comparison of two skills, scores instruction following from 1 to 10, and it does so for each transcript, the winner's and the loser's. It also notes specific issues alongside each score.

The evaluation, step 4 of its process, asks four questions about the agent that ran the skill:

- Did it follow the skill's explicit instructions?
- Did it use the skill's provided tools and scripts?
- Were there missed opportunities to leverage skill content?
- Did it add unnecessary steps not in the skill?